The `file:` parameter of `$client->files->upload()` accepts a `FileParam` or a string, and two common errors come from overlooking that. This applies to the Claude Files API in the Anthropic PHP SDK, 0.43.0 or later with no beta header.

```php
use Anthropic\Core\FileParam;

// TypeError: raw handle
$client->files->upload(file: fopen('upload_me.txt', 'r'));

// Uploads the text "upload_me.txt" as the contents
$client->files->upload(file: 'upload_me.txt');

// Uploads the file on disk
$client->files->upload(
    file: FileParam::fromResource(fopen('upload_me.txt', 'r'), contentType: 'text/plain'),
);
```

An unwrapped handle is rejected, and a bare string is never opened as a path.